Claude Desktop usage reports, which the app sends to Anthropic when a third-party (Desktop 3P) deployment turns on usage analytics, exclude conversation content. They never contain prompts or responses, file names or file contents, tool names, tool inputs or outputs, folder or project names, connector names, or host names. What they do carry includes session counts, token counts, and estimated cost.